"Reconcile the survey" is the task that a land-surveying office hands to its agent on Claude Sonnet 5. The job spans a specialist mapping program, a PDF viewer and a spreadsheet. Some runs click beside the intended point, and others take a step nobody anticipated.

Both symptoms are known limitations of the computer use tool. Claude might make mistakes or hallucinate when it outputs specific coordinates. It might also err or hallucinate when selecting tools, or take unexpected actions to solve a problem. Reliability might be lower with niche applications or with multiple applications at once, and this job has both.

Complex tasks call for careful prompting. The office can break the reconciliation into smaller steps and describe targets by position, such as "the blue Submit button in the bottom-right." It should also review and verify the agent's actions and logs.